Claude Haiku 4.5 exclusively powers Clinical Insights, a feature of Elation Health's primary care platform, according to Anthropic's customer story. The feature delivers summaries of a patient's health story that are cited and clinician-controlled, and it presents them directly within Elation's electronic health record (EHR). Clinical Insights first launched with another model provider before Elation migrated it to Claude.